Sometimes the right reaction to a new summary is to delete nothing: hold on to the whole message list, add the response to it, and continue the request. That applies to Claude API applications with async tools when a call was unfinished at the summary, or when one of the three newest messages carries a `tool_result` block answering an older call. Test for both at every threshold compaction (beta), and only if neither holds rebuild the list as the `compaction` block plus the last three messages.